`cma-with-egress` is what the worker is started through when a self-hosted Claude Managed Agents deployment combines a sandbox image that you built yourself with the egress gateway. The gateway, `cma-egress`, is the proxy that stands between sandboxes and the internet. The instruction applies to custom sandbox images: if you built your own, launch its worker through `cma-with-egress`.